Which edits to a request's thinking configuration are free as far as Claude API prompt caching goes? Spelling out a value that equals its default keeps everything cached, and so does switching `display`. The edits that cost a miss on cached messages, and on some models possibly on the cached tools and system prompt too, are the ones that touch the type of thinking or its budget: `thinking.type` and `budget_tokens`.